**I assumed `javascript_exec` runs in some sandbox apart from the page. Does it matter that the browser is still logged in to my email?**

It matters. `javascript_exec`, the member of the Claude SDK browser toolset (beta, Python and TypeScript) that runs script in a page, has the page's own authority. That authority covers the page's cookies, its storage, and its signed-in sessions, so a script on your email page acts with your login.

Apply this test to every account in the browser profile: would you hand Claude its data and let Claude take its actions? If the answer is no, the profile must not be signed in to that account. Start each session from a fresh browser profile, which has none of your existing logins.